# Questions and answers: the checks in `/create-docker-mcp-tunnel`

`/create-docker-mcp-tunnel`, a command in the mcp-tunnels plugin, sets up an Anthropic MCP tunnel locally so that Claude can reach a private MCP server. It verifies several things along the way.

**What is Claude told to do when a step fails?**
The command directs Claude to check the output of each command it runs and, on a failure, to stop and give a clear diagnosis. It also asks for a brief explanation of every step. Claude works with Bash, Read, Write, Edit and AskUserQuestion; creating the tunnel and uploading the CA certificate are Claude Console actions left to the user.

**What network access is confirmed before setup?**
The host needs outbound access to two destinations. One is `api.anthropic.com:443`. The other is the tunnel edge, at `198.41.192.0/19` and `2606:4700:a0::/44`, on port 7844.

**Is TCP on port 7844 enough?**
No. The requirement covers both TCP and UDP on 7844.

**Does any inbound port have to be opened?**
None is opened.

**How can Claude tell the tunnel token is in place without seeing it?**
After the user edits the deployment directory's `.env` file, Claude runs a quiet match on the token's opening characters, which prints nothing from the file:

```bash
grep -q '^TUNNEL_TOKEN=eyJ' .env
```

A match reports "token looks set"; otherwise the message is "token NOT set — edit .env".

**How do later steps get the domain?**
Claude loads the `.env` values into the current shell, where the OpenSSL and configuration steps can use `TUNNEL_DOMAIN`:

```bash
set -a && . ./.env && set +a
```